Gradle's `implementation(...)` declaration installs the Anthropic Java SDK when it is given the SDK's coordinates as one string. The string has three colon-separated parts: the group `com.anthropic`, the artifact `anthropic-java` and the version `3.24.0`. That single line is how a Gradle project gains the library that Java code uses to call the Claude API.

```groovy
implementation("com.anthropic:anthropic-java:3.24.0")
```